Step 2 of drafting an AI diligence statement (an acknowledgment of AI's role in a piece of work) with Claude or another AI tool is to review and refine the first draft. The author checks that it describes the process accurately. Common refinements include adjusting the scope so all tasks are captured, adding specific details about verification steps, and making the statement reflect the norms and expectations of the author's field.